**Reply to a colleague: will our stack work with self-hosted sandboxes?**

You asked whether the team can run Claude Managed Agents tools on our own machines, and with which models.

Self-hosted sandboxes are in beta under the header `managed-agents-2026-04-01`. Three platforms offer them: the Claude API, Claude Platform on AWS, and Claude Models on Google Cloud (Anthropic managed). Google Cloud involves more building, because we would write the worker ourselves and have it call the Environments Work endpoints. The worker is the process that claims work items and serves sessions.

Twenty models are supported. The Opus choices are `claude-opus-4-5-20251101`, `claude-opus-4-6`, `claude-opus-4-7`, `claude-opus-4-8`, `claude-opus-5`, `claude-opus-5-5` and `claude-opus-5-6`. Sonnet has four: `claude-sonnet-4-6`, `claude-sonnet-5`, `claude-sonnet-5-5` and `claude-sonnet-5-6`. Haiku has `claude-haiku-4-5-20251001` and `claude-haiku-5-5`. The rest are `claude-fable-5`, `claude-fable-5-1`, `claude-fable-5-2`, `claude-mythos-preview`, `claude-mythos-5`, `claude-mythos-5-1` and `claude-mythos-5-2`. Compare our configuration against these exact IDs, including the date suffixes on the two 4-5 models.

Budget time for the sandbox image whichever platform we pick. Anthropic won't inspect or verify it, and tools execute with the permissions of our process. The baseline is a least-privilege, non-root user, no unnecessary Linux capabilities and a read-only root filesystem.

Authentication depends on the platform. The environment service key, `ANTHROPIC_ENVIRONMENT_KEY`, authorizes a worker to poll its environment's work queue, and we would hold it in a secrets manager. On a cloud platform the worker uses that platform's credentials instead, and tool calls must run where they can't reach those credentials or the cloud metadata server.